**Backslashes or forward slashes in a Windows plugin path**

On a Windows machine without Git Bash, PowerShell is the default shell, and a Claude Code plugin hook that runs through it receives paths with native backslashes. An exec-form hook gets backslashes as well. Most other substitutions produce the forward-slash style, `C:/Users/you/...`. This behavior applies to the substituted plugin path variables: `${CLAUDE_PLUGIN_ROOT}`, `${CLAUDE_PLUGIN_DATA}` and `${CLAUDE_PROJECT_DIR}`.